**Why Claude Code can refuse a cloud session without contacting the server**

Work moved into a new cloud session leaves the local process, along with any restrictions that process enforces. Claude Code therefore stops the request locally when the current session is running in restricted mode, and nothing is created on the server. The flag behind this behavior is `--restricted` (Claude Code v2.1.248 and later), and the refusal names it: `Cloud sessions cannot be created from a --restricted session: they would not enforce it.`